Only the attorney takes a privilege designation off the log. Even when a first-pass review concludes that a document is clearly not privileged, that conclusion is logged as a ❌ recommendation with its reasoning written down for spot-checking, and the entry remains designated in the meantime. Claude is told never to drop a designation quietly because of a subjective judgment it made itself. The rule belongs to the privilege-log-review skill, part of the litigation-legal plugin in Anthropic's claude-for-legal repository.